Wei renamed a stage in his saved release-check script from "Scan" to "Scan files". On the next run, the progress view showed those agents in a group of their own rather than under the stage he had declared at the top of the file.

This follows from how Claude Code dynamic workflows match titles. A workflow script orchestrates subagents, and its body calls `phase()` to gather the agents that follow under a title in the progress view. The `meta` block at the top may also list `phases`. When it does, every entry must carry exactly the title handed to `phase()`. A `phase()` title lacking an entry is given a separate progress group.

Wei had updated the `phase()` call but left the old wording in `meta`. He makes the two titles identical, runs `/reload-skills` so the session re-reads the workflow directories, and runs the command again.